Passwords and one-time codes stay out of Claude's context, out of its memory, and out of Anthropic's systems, and the contents of the user's 1Password vault remain invisible to Claude as well. What Claude does know is which login it signed in with for a given task. These visibility limits describe 1Password for Claude, the beta integration for paid plans on Claude Desktop for macOS, which also requires Claude in Chrome.